Lining up a staging organization's Claude rate limits beside a production organization's requires a value that both responses share for the same group. The same need arises when pairing a workspace override with its group, or when storing groups in your own catalog. One field in the Admin API's Rate Limits API is permanent and identical in all of those places: the opaque identifier beginning with `rlg_`, found at `group.id`.